# Glossary: reading search result citations in a Claude Messages API response

These terms apply to replies from supported models, `claude-opus-5-6` among them, when citations are enabled on `search_result` blocks.

**Pre-fetched result.** This is a `search_result` block placed directly in a user message.

**Tool-returned result.** This is a `search_result` block that a custom tool sends back inside a `tool_result`. The Messages API allows both kinds in one conversation, so a single reply may cite one of each. Managed Agents differs: it takes search results only in tool results, and its `agent.message` events contain no citations.

**Uncited text block.** The assistant's `content` includes text blocks that have no `citations` field, such as the lead-in "Here's what I found about Acme Dashboard:".

**Cited text block.** Its `citations` array contains `search_result_location` objects. Cited and uncited blocks alternate, and the complete answer exists only when all of them are read in sequence.

**`search_result_index`.** This number says which result was cited. Start at 0 and count each `search_result` block in the request as it appears, making no distinction between user messages and tool results.

**`start_block_index` and `end_block_index`.** Together they select a slice of the result's `content` array. The start is 0-based and included, while the end is excluded. A start of 1 and an end of 2 therefore means the second block alone.

**`cited_text`.** It holds exactly the text of the blocks in that slice.

**Repeated fields.** All citations of one multi-block result share its `source`, `title` and `search_result_index`. An application that wants the specific passage has to look at the block indices and `cited_text`, because those are the fields that vary from passage to passage.